A solar-panel installer runs a quote writer and a maintenance-report tool from one Google Cloud project. A manager proposes giving each tool its own space for uploads and jobs, assuming this also keeps the quote developers out of the maintenance work.

Workspaces in Claude Models on Google Cloud (Anthropic managed), the Claude API reached through a Google Cloud project, deliver only the first half. Each workspace has its own ID. Files, skills, batches, Claude Managed Agents sessions, and other workspace resources belong to the workspace whose ID was set for the request, for example through `ANTHROPIC_GOOGLE_CLOUD_WORKSPACE_ID`. The two tools' resources stay sorted.

Access works differently. IAM roles such as `roles/claude.user` are granted on the project, so a role reaches every workspace in it. A quote developer with that role can send requests to the maintenance workspace too. Separate access takes a separate Google Cloud project per team.